**Telling the Claude API which increase request to fetch**

To pick out a specific spend limit increase request, a caller writes that request's ID, a string, into the URL path itself. In a shell command the ID can come from an environment variable:

```bash
curl https://api.anthropic.com/v1/organizations/spend_limit_increase_requests/$SPEND_LIMIT_INCREASE_REQUEST_ID \
    -H 'anthropic-version: 2026-10-21' \
    -H "Authorization: Bearer $ANTHROPIC_API_KEY"
```

That final path segment is the single path parameter that the Get Spend Limit Increase Request endpoint of the Claude API accepts, and its name is `spend_limit_increase_request_id`.